List Project Tag Values is a beta organization endpoint in the Claude API that returns the values on one project tag key's list. The tag key is chosen with the `project_tag_key_id` path segment, which is followed by `/values`. Results are ordered by the lower-case form of each value.

```
GET /v1/organizations/apps/project_tag_keys/{project_tag_key_id}/values
```